**How to set up company-account sign-in to an LLM gateway in Claude Code**

An organization that runs an LLM gateway for Claude Code can have developers sign in to it with their company accounts. The setting for this is `inferenceIdpOidc`, an object that requires Claude Code v2.1.347 or later. While it is unset, which is the default, developers authenticate with a gateway credential instead.

1. Collect the client ID that your identity provider gave you. It goes in the string field `clientId`, which is always required.
2. Find the identity provider's issuer URL for the `issuer` field. You may leave `issuer` out only if you set both `authorizationUrl` (the authorization endpoint) and `tokenUrl` (the token endpoint).
3. Put the gateway's address in `ANTHROPIC_BASE_URL` under `env`. That address must start with `https`.
4. Deploy the result through a managed source on each machine: `managed-settings.json`, the macOS plist, or the Windows HKLM registry. The key has Managed scope, and Claude Code ignores it in a per-user registry policy, in server-managed settings, and in policy helper output.

A complete `managed-settings.json` looks like this:

```json
{
  "env": {
    "ANTHROPIC_BASE_URL": "https://llm-gateway.example.com"
  },
  "inferenceIdpOidc": {
    "clientId": "YOUR_CLIENT_ID",
    "issuer": "https://login.microsoftonline.com/YOUR_TENANT_ID/v2.0"
  }
}
```

Once a session uses company sign-in, the gateway receives only the token from that sign-in. Claude Code does not send it the developer's own API key, auth token, `apiKeyHelper` output, or claude.ai login.